Anthropic's case study on Quantium, the data analytics and AI consulting company, opens with two headline results from its use of Claude. The first concerns adoption: 89% of Quantium's team members used AI daily in their work. The second concerns speed: with Claude, complex client proposals took hours, where they had earlier taken weeks.